**Q: Installing a code intelligence plugin in Claude Code also installs the language server for me, doesn't it?**

No, the language server binary is something you install separately. A code intelligence plugin connects to that binary, and Claude Code spawns it by command name from your `PATH`. If the command isn't found there, the language server doesn't start and Claude sees no diagnostics from it.

The `PATH` that counts is the one in the terminal you start `claude` from. You can confirm the binary is there with a command such as:

```shell
which typescript-language-server
```

After installing the binary, start a new Claude Code session.